**After aliasing for `anthropic` Python SDK 1.x, how can I confirm it worked, and how would it fail?**

Start the application's entry point with exactly this sequence, before any other lines:

```python
import httpx2

httpx2.alias_httpx()

import httpx
```

Once it has run, the name `httpx` refers to the `httpx2` module, the fork that SDK 1.x uses. A quick check is `httpx.Client is httpx2.Client`, which now holds true.

The failure to know about is ordering. If `httpx` or `httpcore` was imported before the call, `alias_httpx()` raises `RuntimeError`, and the cure is to move the call above whatever imported them. Repetition is harmless, because a second call is a no-op. Use this only in applications, not on a library's import path.